**No account matched after someone signed in with Claude from our connector. Can we silently create one, since they already approved on Claude's page?**

Not silently. When your lookup by `sub` and then by email address finds no account, present your privacy policy and your own terms to the person before you create one. After that, show any sign-up steps you have, in the same browser session, and move on to your permission screen.

Think about the later life of that account too. Someone who signs up with Claude has no password with you, and a product that offers this sign-up should plan for people who lose access to Claude. Signing in with Claude is a beta service, and its endpoints, parameters and behavior can change.